Farmers using an irrigation-planning agent on `claude-sonnet-5-6` keep season-long threads. When a thread hits the Claude API 400 "The block is bound to a different conversation", the app currently wipes it and starts over. The error means a thinking block failed the prefix check, for instance because earlier content changed.

The thread can survive. The app sends the beta header `thinking-binding-controls-2026-08-01` and `prefix_mismatch_behavior: "error"` on every request. When the 400 arrives, it logs the error and switches that one conversation to this setting for all later requests:

```json
{
  "thinking": {
    "type": "adaptive",
    "block_binding": {
      "prefix_mismatch_behavior": "drop_block"
    }
  }
}
```

It stores that choice with the conversation, since the API doesn't keep it between requests, and resends once. Dropping thinking can cost more and affect quality and latency. If the identical error returns, the setting never reached the API.